**Q: Every result in my Claude message batch says `succeeded`, so nothing got blocked by the safety filters, right? I assumed a declined request would show up as a failure.**

That assumption will make you miss refusals. In Claude's Message Batches, which run Messages API requests asynchronously, a request declined by a safety classifier is still reported with the result type `succeeded`. What marks it is the message's stop reason, which is `refusal`. A batch full of `succeeded` results can therefore contain declined requests, and you need to read `stop_reason` as well. With the Python SDK, where `entry` is one item of the batch's results:

```python
result = entry.result
if result.type == "succeeded" and result.message.stop_reason == "refusal":
    print(entry.custom_id)
```